Spend limits and the usage tier's monthly spend cap on Claude Models on Google Cloud (Anthropic managed) don't stop traffic at the exact moment spending crosses them. Recent usage can take a few hours to be counted. During that delay, requests may continue to succeed past the cap or limit, and the customer pays for that additional usage.